**Preventing an action outright in Claude Tag**

When an action by Claude Tag has to be ruled out completely, the right tool is a setting or an access control. Writing "never do this" as a sentence for Claude to read is not a substitute, because such a sentence steers Claude without locking the action away. That caution applies to channel instructions, the person-written rules for a channel: Claude adheres to them closely, yet they remain guidance and do not work as a hard lock.